"No progress documented" is the kind of entry a status report from Claude in Claude.ai should carry when information can't be found, for example when there is no Slack discussion or Drive files haven't been updated. Stating the gap is better than having it silently smoothed over. The user can specify this handling in the prompt:

```
If you don't find information for a work stream, note that explicitly rather than omitting it.
```